**Q: I assumed the Vertex US multi-region endpoint and the Vertex EU region came to the Anthropic Java SDK together, since we have the US one working on 2.21.0. Why don't I see EU?**

They shipped separately, two days apart. Version 2.21.0 of the Anthropic Java SDK, released on 2026-04-07, added support for the Vertex US multi-region endpoint, along with support for the claude-mythos-preview model. The Vertex EU region was added in version 2.24.0 on 2026-04-09. Your 2.21.0 build therefore covers the US multi-region endpoint and claude-mythos-preview but predates the EU addition. Upgrade to 2.24.0 or a later release to get the Vertex EU region.